**Decision guide: where a contribution to the Bedrock prompt engineering tutorial should go**

Anthropic's Prompt Engineering Interactive Tutorial has an Amazon Bedrock edition, kept in the anthropics/courses GitHub repository. Its contributing guidelines, in `prompt_engineering_interactive_tutorial/AmazonBedrock/CONTRIBUTING.md`, send different kinds of concern to different places.

**You found a bug or want to suggest a feature.** Use the GitHub issue tracker. Before filing, look through the existing open issues and the recently closed ones to make sure nobody has already reported the same thing.

**You found a potential security issue.** Keep it off the public tracker. The guidelines say, "Please do **not** create a public github issue." Notify AWS/Amazon Security instead, through the vulnerability reporting page at http://aws.amazon.com/security/vulnerability-reporting/.

**You want to change the files yourself.** The route is a pull request, which is a proposed change sent from your own copy of the repository. Three checks come first. Confirm that you are working against the latest source on the *main* branch. Review open and recently merged pull requests in case someone has already addressed the problem. If the work is significant, open an issue to discuss it, a step the maintainers ask for because they do not want a contributor's time to be wasted.

**You have a question about conduct.** The project has adopted the Amazon Open Source Code of Conduct, published at https://aws.github.io/code-of-conduct. More information is in the Code of Conduct FAQ at https://aws.github.io/code-of-conduct-faq, and additional questions or comments go to opensource-codeofconduct@amazon.com.